The `/create-docker-mcp-tunnel` command, part of the mcp-tunnels plugin in anthropics/claude-plugins-official, relies on two primary diagnostics when a Docker Compose MCP tunnel misbehaves. The log of cloudflared, the tunnel agent, covers the token and reachability of the tunnel edge. The log of mcp-proxy, Anthropic's proxy, covers config, certificates and routing.

```bash
docker compose logs cloudflared
docker compose logs mcp-proxy
```

The command recommends examining the outbound connection first, the inner TLS handshake second, and upstream routing last.